**Code review: a small streaming script on Anthropic Ruby SDK 0.1.0-alpha.1**

A teammate submitted a script targeting version 0.1.0-alpha.1 (2025-04-08) of the Anthropic Ruby SDK (anthropic-sdk-ruby). In it, `stream` is an SDK `Stream` object, `page` is an instance of a pagination class, `model` is an SDK model object, and `client` is the SDK client.

```ruby
for item in stream
  p item
end

items = page.to_enum
puts model.to_json
puts client.inspect
```

**The `for` loop.** This form is valid: `for item in stream` iteration on `Stream` objects arrived in 0.1.0-alpha.1. It was listed as a breaking change, so older stream-handling code in the repository deserves a second look.

**`to_enum` on a page.** Approved. That release fixed both `to_enum` and `enum_for` for pagination classes.

**`to_json` and `inspect`.** The base model gained `to_json` in this version, and the client's `.inspect` output was improved. Unions were implemented in the same release, and the client gained support for Ruby's rightward assignment.

**Field names.** If a field seems to be missing under its API name, check for a rename. Starting with this version, fields colliding with Ruby internals were renamed. The SDK also began escaping path params and handling query, header and body params with identical names.

**Before merging.** The rest of the project should be checked against the other breaking changes: a flatter error hierarchy, const enums, improved request options signatures, nested models under deeply nested resources, non-final path params moved into the params argument, and the removal of top-level aliases for relocated classes.